**If `claude_plugin_updated` fires, does that mean members now have the new build of the plugin?**

It doesn't tell you that. On the Compliance API Activity Feed for Claude Enterprise, `claude_plugin_updated` means a new version was uploaded to a plugin that already existed. The version members actually get, called the served version, is tracked by a different event.

| What happened | Event |
| --- | --- |
| A version is stored | `claude_plugin_version_created` |
| A new version is uploaded to an existing plugin | `claude_plugin_updated` |
| The served version changes | `claude_plugin_served_version_updated` |

To follow what members are running, including promotions and rollbacks made through the Plugins API, watch `claude_plugin_served_version_updated`. To follow every stored version, watch `claude_plugin_version_created`.